**`marketplace_repo_sign_in_required`**

`marketplace_repo_sign_in_required` is a code that plugin marketplace validation in the Claude Enterprise Plugins API can report, meaning that a GitHub sign-in is needed. It stems from how validation reaches GitHub: `validate_repository` reads the repository anonymously, and both it and `validate_archive` read anonymously any plugin source located on GitHub outside the repository. The other visible consequence of that anonymous access is that private repositories and private plugin sources are reported as not found.